Every night a real-estate listing site enriches thousands of property records, and each record needs a lookup against a remote tool server that speaks the Model Context Protocol (MCP). The developer loops over single Messages API calls because she assumes bulk submission can't reach outside tools.

It can. The MCP connector, a beta feature that lets the Claude API connect to remote MCP servers without a separate client, also works in the Message Batches API. She includes `mcp_servers` in her batch requests; on the Messages API that parameter is paired with a matching `mcp_toolset` entry in `tools`. As for cost, MCP tool calls made through the Batches API are priced the same as MCP tool calls in regular Messages API requests.